**Q: If agents write the code, what does Anthropic say humans still have to do?**

Supervise, validate and exercise judgment. Anthropic's January 21, 2026 article, "Eight trends defining how software gets built in 2026," concluded that the shift to agentic coding, in which engineers coordinate AI agents that write code, relies on active collaboration. It described AI as a constant collaborator and said that using it effectively requires supervision, validation and human judgment. Anthropic called this a critical nuance that emerged from studying how developers actually work with AI. It pointed to research from its Societal Impacts team, in which developers used AI in roughly 60% of their work yet reported being able to "fully delegate" only 0-20% of tasks.